An enzymologist measured one sample every minute, so a single sample has a whole series of readings. He is unsure how to fit them into a table.

The flattening guide of the instrument-data-to-allotrope skill, in the Bio-Research plugin of Anthropic's knowledge-work-plugins repository, says that data cubes in ASM (hierarchical JSON), meaning time series and spectra, need special handling. It offers three options. The first expands to rows, with each point as a row:

```csv
sample_id,time_seconds,absorbance
Sample_A,0,0.100
Sample_A,60,0.125
Sample_A,120,0.150
```

The second is wide format, with measurements as columns:

```csv
sample_id,abs_0s,abs_60s,abs_120s
Sample_A,0.100,0.125,0.150
```

The third keeps a JSON array in a single cell, which only some systems support:

```csv
sample_id,absorbance_timeseries
Sample_A,"[0.100,0.125,0.150]"
```

All three layouts hold the same three absorbance values. The array option depends on whether the receiving system supports it.